**Decision guide: token or server API key for pausing a self-hosted Claude Managed Agents agent**

A pause halts an agent's running sessions and refuses new work on a self-hosted Claude Managed Agents server. Two credentials can authorize it, and the choice affects who can undo it.

*Your server has single sign-on, and you are an administrator or the agent's creator.* Use your single sign-on token. Run the terminal login command with `-print-env`, which makes it print the token, and give the command either the server's `https://` address or a port forward to `127.0.0.1`. In a terminal that points at the server, unset `ANTHROPIC_API_KEY` and put the token in `ANTHROPIC_AUTH_TOKEN`. Your requests then carry `Authorization: Bearer $ANTHROPIC_AUTH_TOKEN` and leave out `x-api-key`.

*Your server has no single sign-on.* This is the default state of a server. Send the server API key in the `x-api-key` header.

*Single sign-on exists, but you can't obtain a token.* The server API key is the fallback, although the single sign-on settings may be configured to refuse it.

*Consider who will unpause.* The server treats its API key as an administrator. Under the built-in roles, a pause set by an administrator can be lifted only by an administrator, so a pause sent with the key has that same restriction. Ownership can also change hands: when a non-administrator has paused the agent and an administrator then pauses it too, the pause belongs to the administrator from that point.